# Questions about owning and sharing a plugin made with Create with Claude

Create with Claude is the option in claude.ai and the Claude desktop app that produces a plugin (skills, commands, and connectors in one package) from a conversation.

**Does saving the plugin list it in Anthropic's directory?**
No. The plugin is personal: it's made for its creator and kept on the creator's account. It isn't an entry in Anthropic's plugin directory, and a plugin that exists only on an account can't be submitted there as it is, since the directory reads from a GitHub repository.

**Can two colleagues get a copy of my setup?**
If your organization is on a Team or Enterprise plan, open the plugin's page and share it with those specific people.

**What about everyone in the company?**
Team and Enterprise plans also allow publishing the plugin to your organization's library, which is how it reaches the whole organization.

**Will I have the plugin in Claude Code?**
Yes, as a synced plugin. It's on your account for the organization you created it in, which also covers your chats and Cowork.

**I already know the exact wording I want. Do I need the conversation?**
No. The same **Add** menu on the your plugins page has **Create a plugin**. It asks in a form for the plugin's name and what it helps with, and then gives you an editor in which to write the skills, commands, and connectors yourself. It's the better fit than Create with Claude when the content of each piece is already settled in your mind.